**"Course Navigation" and "Assignment Edit" in the Claude LTI setup**

"Course Navigation" and "Assignment Edit" are the two options that Anthropic suggests a Canvas administrator add when integrating Canvas with Claude for Education. The suggestion also includes clearing out the default options that Canvas supplies. This is a recommendation from Anthropic, and it applies to the **Placements** section of the Claude LTI Developer Key.